`/apollo:prospect`, a skill in the Apollo plugin for Claude Code and Cowork, starts from an ICP (ideal customer profile) described in plain English. Its pipeline searches for matching companies, bulk-enriches their firmographic data, finds decision makers and reveals their contact info through bulk enrichment. The output is a ranked lead table with ICP fit scores.